**I made the base branch protected and the Sentry autofix server still won't start. What is it checking for?**

The Sentry autofix quickstart (`managed-agents/sentry-autofix` in anthropics/claude-quickstarts) looks for an active GitHub ruleset that requires a pull request on the branch named in `GITHUB_BASE_BRANCH`. When it finds none, the server exits with "is not protected" or "classic branch protection rule but no ruleset". Two setups that look like protection fail this check: a classic branch protection rule, and a ruleset left in Evaluate mode. Create a ruleset that requires a pull request for that branch, set its enforcement to Active, and start the server again.